**Timing, labeling, and filtering any Claude Code hook**

To cancel a Claude Code hook after a set number of seconds, add `timeout` to its handler. Custom spinner text during the run comes from `statusMessage`, narrowing which calls trigger the hook is the job of `if`, and one-time behavior in skill frontmatter comes from `once`. All four may be left out. The one shared field you must supply is `type`, whose value is `"command"`, `"http"`, `"mcp_tool"`, `"prompt"`, or `"agent"`. Together these are the common fields, and they work on all five kinds of handler.

```json
{
  "type": "command",
  "command": "/path/to/lint-check.sh",
  "timeout": 30,
  "statusMessage": "Linting"
}
```